**Getting a company-provided local MCP server into Claude Desktop**

A member of a Team or Enterprise organization who hears that the company uploaded a desktop extension installs it from the directory inside the Claude desktop app. The route there depends on the layout of the **Settings** menu. When the menu shows an **Extensions** row, that row is the starting point; otherwise the path is **Settings > Desktop app**, followed by **Manage** beside **Extensions**. From that page, **Browse extensions** leads to the directory, where the member picks the uploaded extension, chooses **Install**, and confirms.